**Q: Binder Gauntlet reports an instability index, but I get the sense its authors don't put much weight on it. Fair?**

A: Fair. The Binder Gauntlet back-tests page says the instability index is "shown because it is asked for, not because it discriminates". It sits in a group of other descriptors with the lysine count, the helix-favouring residue share, and the absorbance at 280 nm of a 1 mg/ml solution. That absorbance is calculated from Trp and Tyr content, and a value of zero means not measurable. A separate size-and-interface group holds length, molecular weight, and the surface buried in the interface on the binder side. None of the reference ranges for these descriptors is a pass line.